**Q: The `prompt-eng-interactive-tutorial` repo says one thing and Anthropic's "Prompting best practices" page says another. Which wins?**

Follow "Prompting best practices". The GitHub tutorial, `anthropics/prompt-eng-interactive-tutorial`, was written for Claude 3 models, while "Prompting best practices" is the living reference and includes model-specific tuning guidance for Claude's latest models. Anthropic's advice is to go with that page wherever the two differ.

The tutorial still has a use. It is interactive, filled with examples, and teaches prompt engineering fundamentals, and Anthropic suggests that interactive learners can begin with it. You can find it here:

```
https://github.com/anthropics/prompt-eng-interactive-tutorial
```